Before approving a new research tool for her consulting team, Priya always asks the same two things: who stands behind the content, and is there enough of it to rely on when a client decision depends on the answer?

Guidepoint addresses both on its page in the Claude marketplace, where it is offered as a plugin for Claude. On the first question, Guidepoint says its offering is powered by its in-house team of former investment analysts. On the second, the company says it combines "institutional-grade quality with the volume needed for decision-critical work." The listing puts a number on that volume, citing 100,000+ compliance-reviewed expert interview transcripts. These are Guidepoint's own descriptions of itself, and Priya can record them in her review as the vendor's claims about its staff and its library.